**Does the audience value change between the STS and EKS ways of federating to Claude?**

*Terraform module author here. I want to know if this can be one constant.*

One constant is enough. Both AWS paths for Claude API Workload Identity Federation use `https://api.anthropic.com` as the audience, the value that says who the identity token is meant for. Only the place where you set it differs.

With STS, pass it as the audience of `GetWebIdentityToken`. In boto3 that looks like `Audience=["https://api.anthropic.com"]`.

With EKS projected tokens, it is the `audience` of the `serviceAccountToken` projection in the Pod spec, and that projection sets the token's `aud` claim:

```yaml
- serviceAccountToken:
    audience: https://api.anthropic.com
    expirationSeconds: 600
    path: token
```